# Claude Skills and progressive disclosure

Given clear instructions and examples, Claude can generate high-quality visual designs. Getting that quality routinely is harder, because it often takes detailed prompting and iterative refinement, which cost time and use up context. Skills address this cost. A person packages the process once as a Skill and can then activate it quickly in any conversation.

A Skill that Claude creates on request has two kinds of parts. The main instruction file, `SKILL.md`, sets out when and how the Skill activates. Supporting reference files carry the material to consult, such as design exemplars or lists of techniques. After the Skill is added to the user's Claude Skills library, it can be used right away.

Claude does not read all of this material up front. It loads a Skill in stages, a method called progressive disclosure:

1. **Metadata.** While working on a task, Claude first scans the Skill's metadata, which is the description at the top, to judge whether the Skill is relevant.
2. **Instructions.** The full instructions load only if the Skill matches the task.
3. **Reference files.** Each one loads only when it is actually needed.

Staged loading is what allows a user to keep many Skills available without overwhelming Claude's context. Consider a design Skill with a catalog of 400+ visual techniques. For a task that does not match its description, Claude goes no further than the metadata. On a matching task the instructions load, but the catalog stays unloaded until Claude has to select techniques for a specific weakness in the design.